**Someone archived a workspace last week. Which CloudTrail event type should I search?**

Search the Management events. On Claude Platform on AWS, workspace actions such as `ArchiveWorkspace` are organization-scoped control-plane operations, and CloudTrail classifies them as Management events. Four other groups get that classification for the same reason: external key actions (for example `RegisterKey`), telemetry destination actions (for example `DeleteAccountTelemetryDestination`), compliance actions (for example `ListComplianceActivities`), and the rate limit increase request actions (for example `CreateAccountRateLimitIncreaseRequest`). The other class, Data events, covers high-volume data-plane operations such as inference, so an archived workspace won't appear there.